Priya maintains a small catalog of Claude Code plugins for her design agency and serves it from a plain web server. A colleague added the catalog by its web address, but the plugins listed with paths into neighboring folders could not be used.

A marketplace source tells Claude Code where to fetch a catalog's `marketplace.json` file. With the `url` type, the `url` field is a direct link to that file, and Claude Code downloads nothing else. No neighboring folders arrive, so plugins in such a marketplace can't use relative-path plugin sources.

```json
{ "source": "url", "url": "https://plugins.example.com/marketplace.json" }
```

Priya can give each plugin entry a remote source of its own, such as a GitHub repository. She can also publish the catalog as a repository and use the `git` marketplace type, where `url` names a repository to clone.